Legacy zero data retention (Legacy ZDR) changes how a Claude Platform organization attaches a customer-managed encryption key (CMEK) to a workspace. On the Claude Console's Data retention page, select the workspace and then **Standard data retention**, which makes the **Encryption key** setting appear. Once you click **Save**, the data retention terms need a click on **Accept**.